`does not load (...), so Claude Code ignores the whole file` is a warning that comes after the success line of four shell commands: `claude plugin install`, `claude plugin enable`, `claude plugin disable`, and `claude plugin marketplace add`. The command itself worked. The problem is in the settings file that the warning names, which has an error. Until that error is fixed, Claude Code ignores the entire file, and that includes anything the command just wrote to it.